Marek, who built a recipe-scaling add-on for Claude, prefers examples to prose. His project's front page is one sentence followed by three long code blocks, and he assumes that is plenty of text for a public listing.

It falls short of what Anthropic's directory asks of a Claude plugin. A submitted plugin needs a `README.md` in the plugin folder with at least 40 words, and words inside code blocks don't count toward that minimum. Marek's examples add nothing to the total, so his single sentence is all that counts.

He fixes it by writing ordinary prose outside the code blocks that says what the plugin does, how to use it, and what data it sends. Running `claude plugin validate` in Claude Code won't catch a short README, because the directory's README check runs through **Validate** in the developer portal and not in the command.